**Q: If both `ANTHROPIC_API_KEY` and `ANTHROPIC_AUTH_TOKEN` are set, the token wins, right? I'm about to change member roles in our Claude Console org through the Admin API.**

It works the other way around: with both variables present, the SDK and the `ant` CLI send the API key and not the token. That matters for your job, because in a Claude Console organization the Admin API calls that invite people or that add, change, or remove members are sent with an access token carrying the `org:admin` scope. Clear the key first, then sign in and export the token:

```bash
unset ANTHROPIC_API_KEY

ant auth login --profile admin --admin
export ANTHROPIC_AUTH_TOKEN=$(ant auth print-credentials \
  --profile admin --access-token)
```

Obtaining the token requires the admin role. The sign-in also makes `admin` the CLI's active profile for your other shells, so switch back when you finish.